One of the findings Aisha selected came back with no fix, and as the security lead of a small startup she needs to decide what to do about it. The Claude Security plugin for Claude Code calls this a declined unit, and its note, `F<n>.md`, explains the outcome.

The note says how many attempts were made and that none passed the review by the panel of agents. When `confirmed` is false, it instead says the review found the finding not exploitable as the report describes at this revision. It also gives the reason, any claim not made with confidence, the original recommendation, and the rejected attempt's diffstat when the verifier reviewed a diff. The rejected diff itself does not survive the run, so Aisha works from the reason and the recommendation.